# Troubleshooting Google Cloud access from the self-hosted Agent Proxy

These entries apply to Claude Code's self-hosted Agent Proxy when it uses a Google Cloud identity to read Secret Manager or to add tokens to sessions' requests.

**In GKE, the proxy acts as the node's service account.** This can happen when Workload Identity isn't set up for the proxy's Kubernetes service account. Set it up. Unless `GOOGLE_APPLICATION_CREDENTIALS` is set, the proxy gets its identity from the metadata server: the Workload Identity one in GKE, or the attached service account on a VM.

**The proxy can't reach Google.** Allow plain HTTP to the metadata server. Allow HTTPS to `secretmanager.googleapis.com` and to the token hosts in the credential file, for example `sts.googleapis.com`, `oauth2.googleapis.com`, and `iamcredentials.googleapis.com`. Private Google Access works for these calls.

**A federation file is refused.** The proxy rejects AWS, executable, and certificate sources. Supply the token from a file, or from a URL on a loopback or link-local IP address. The other accepted file types are a service account key and impersonation sourced from a key or from federation.

**ID tokens fail with federation.** Confirm that the file includes `service_account_impersonation_url` and that the federated principal has Service Account Token Creator on the service account. Impersonation requires that role for its source credentials too.

**An ID token's audience isn't permitted.** A `gcp_id_token` entry with no audiences listed for a host allows only that host's URL as the audience. List the audience for that host in the entry's `audiences` field, which names the only audiences its tokens may be for.

**Access-token calls to a host are refused.** A `gcp_access_token` entry serves Google's API hosts alone. A Private Service Connect endpoint behind your own DNS name isn't one.